Anthropic's article "Building AI agents for the enterprise," dated April 30, 2026, made a claim about which companies benefit most from AI. It stated: "The companies getting the biggest returns from AI are being deliberate about how they teach it to employees, where they apply it, and what they build next." The statement names three areas of deliberate choice.